**Q: Same Claude Code setting defined in my user settings and in the project's settings. Which wins?**

A: Between those two, the project value overrides the user value. Claude Code merges settings across four scopes: managed, user, project and local. Managed settings apply first when they are present. Among the other three, the closer scope overrides the broader one, in the order local, then project, then user. A local value would therefore override both of yours.

Some settings can also be set by command-line flags or environment variables, which form another override layer. Run `/status` in a session to see which settings sources are active, including whether managed settings are in effect.